Users on an organization-created (self-managed) seat tier in Claude for government can work only with the Claude models that their tier permits, and a tier that permits none leaves them without access to any model. Permitting only models marked **Deprecated** is also a problem, because the model picker in Claude Desktop omits them; at least one non-deprecated model should be included. The choice is made in the tier's **Allowed models** field.